**Matching an API error event to the request that caused it**

During an incident, site reliability engineer Fatima finds an API error event from a Claude Agent SDK agent in her log store. She needs the application request it belongs to, and her current method is comparing clock times by eye.

The OTLP (OpenTelemetry Protocol) event log records from an Agent SDK run can be joined directly. With `TRACEPARENT` set, each record's `trace_id` and `span_id` match the application's trace, so her backend can link events to spans. The SDK sets `TRACEPARENT` automatically when `query()` is called while an OpenTelemetry span is active in the application. Log events are enabled with `CLAUDE_CODE_ENABLE_TELEMETRY=1` and `OTEL_LOGS_EXPORTER=otlp`.

The version matters. Before Claude Code v2.1.212, event records emitted outside an active span didn't carry `trace_id` or `span_id`, so records with those fields missing may come from an older CLI.